# Questions from an Argo CD user rotating a self-supplied tunnel CA

These answers apply to a Claude Enterprise MCP tunnel on Kubernetes for which you supplied a certificate authority (CA) and its key, named in `certificates.caSecret`. Argo CD installs follow the Helm instructions wherever no Argo CD instruction exists. Substitute your install's name for `mcp-tunnel` if it differs.

**How does the new CA reach the cluster?** After an Owner has helped you add it to the tunnel, store it in each cluster under a Secret name that differs from the current one:

```bash
kubectl -n mcp-tunnel create secret generic tunnel-ca-next \
  --from-file=ca.crt --from-file=ca.key
```

Write down the existing `certificates.caSecret` value, then point it at the new Secret.

**What makes setup issue a certificate?** Helm users upgrade at their recorded chart version and digest with `--set setup.force=true`. Argo CD users skip that command: they perform a single full sync with `setup.skip: false` and afterwards return the value to `true`. The new certificate goes into service here, and `helm rollback` won't reverse it.

**How do I confirm the result?** Decode `tls.crt` from the `mcp-tunnel` Secret and pipe it into `openssl verify -no-CApath -no-CAstore -CAfile ca.crt`, using the new `ca.crt`. After `OK`, run `kubectl -n mcp-tunnel rollout restart deployment/mcp-tunnel`, and wait for `kubectl -n mcp-tunnel get pods -l app.kubernetes.io/component=gateway` to list no old pod. Without `OK`, revoke nothing, fix any setup error and issue again, leaving the recorded old Secret name untouched.

**Can I return to the old CA?** Yes, provided it is active with more than 90 days remaining. Restore the old name in `certificates.caSecret`, run setup the same way, and repeat the check and restart with the old `ca.crt`, all before anyone revokes the new CA. Keep the old CA unrevoked, then revoke the unused certificate and delete the new Secret.